One pull request comment can produce several billed classifier runs in Claude Approvals. Consider a repository where multiple subdirectories have their own `.claude/classifiers/` folder, and each folder defines the same custom classifier, `repo/change_risk`. Naming it once can start multiple runs, each charged separately:

```
@claude approvals rerun repo/change_risk
```

This billing behavior applies to the single-classifier rerun command, `@claude approvals rerun <classifier>`.